**Q: A friend told me that Claude responds better when the request sounds elaborate and technical, so I've been dressing mine up. Is that right?**

Your friend has it backwards on the wording. When you write a prompt for Claude, explain the request simply and clearly. Compare "Facilitate an optimized articulation of the attached communication" with "Rewrite this email so that it is shorter and friendlier." The second version states the task in ordinary words and is more specific about the result.

A simple ask doesn't require a short prompt. You should still give Claude as much context as possible, such as who will read the email and why you are sending it. Keep the request itself plain, and let the background sit around it.